Before launch, the developer of a ski-resort trip assistant is tracking down two requests that come back with status 400. Both involve tools changing during a conversation under the Claude API beta `inline-tools-2026-09-15`.

The first request took a name already used by one kind of tool and assigned it to a tool of a different type. Redefining a same-name tool's description or schema is allowed, but reusing a name for a different type of tool is rejected, so the new tool needs its own name.

The second request had `defer_loading: true` on every entry in `tools`. A request with all tools deferred is a 400 unless it sends the `inline-tools-2026-09-15` header and also has a `tool_addition` block in `messages`; one without the other is not enough. Keeping at least one non-deferred tool in `tools`, such as a tool search tool, avoids that case.